**Q: I misspelled a field in `--transform` twice today. `ant` errored on a retrieve but sailed through on a list. Why the difference?**

The Claude API's `ant` CLI handles an unmatched GJSON path according to what the path was tested against.

Against a response body, a miss is a failure. `ant` writes an error and the body to stderr, writes nothing to stdout, and exits with code 1. This applies to commands that return a single resource, such as your retrieve, and to list commands run with `--format raw`. The request has already gone out by then, so a create or update still takes effect.

Against an individual item of a list or a stream, a miss is tolerated. That item is printed in full and the command doesn't fail, which is what you saw on the list.